`/code-connect-components` belongs to the Figma plugin for Claude Code, and it establishes mappings between Figma components and their implementations in the user's codebase.

```
/code-connect-components
```

A related example prompt in the plugin's listing on the Claude plugin marketplace applies the idea to a single component: "Connect my Button component to its Figma counterpart".